The **Add plugins** dialog in Claude for Government says what to change when a skill uploaded on its own is rejected. Rejected content includes files outside a plugin package's accepted text formats, such as `.py` or `.sh` scripts. It also includes frontmatter fields such as `hooks` and `allowed-tools`, and `!` commands in `SKILL.md`. These are examples of what the standalone skill upload refuses, not necessarily the complete list.